**Incident review: a redeploy during a running Managed Agents session (Java worker)**

*Summary.* A Java worker that follows Managed Agents sessions through `client.beta().sessions().events()` was redeployed mid-session. Its resume code had three defects.

*Defect 1: history before stream.* The worker listed past events and opened the server-sent events stream afterwards, so nothing was buffering live events during the listing. The fix calls `streamStreaming(session.id())` first, in try-with-resources, and lists history inside that block while the open stream buffers.

*Defect 2: an unanswered `ask`.* A tool call had paused for a decision, with `evaluated_permission` set to `ask`, just before the redeploy. The worker collected only ids from the history and never replied. A reconnecting client must answer paused calls as in its ordinary loop, and that duty includes an `ask` in the history with no confirmation and no result. The worker now sends a confirmation for such a call, where `toolUseId` holds the paused call's id:

```java
client.beta().sessions().events().send(session.id(), EventSendParams.builder()
    .addEvent(BetaManagedAgentsUserToolConfirmationEventParams.builder()
        .toolUseId(toolUseId)
        .result(BetaManagedAgentsUserToolConfirmationEventParams.Result.DENY)
        .build())
    .build());
```

It sends `Result.DENY` when unattended and `Result.ALLOW` when a person or rule approves.

*Defect 3: leaving on any idle event.* The tail loop exited at the first idle status. An idle status whose stop reason is `requires_action` means the session is waiting on the client, so the loop has to continue and answer each paused call at that call's own event. The corrected branch exits only for other stop reasons:

```java
if (event.isSessionStatusIdle()) {
    if (!event.asSessionStatusIdle().stopReason().isRequiresAction()) break;
}
```